**Our marketing team just got Claude Tag in Slack. Where do I actually type things, and where do the answers show up?**

You type in the Slack channel where the work already happens. A Claude Tag prompt is an ordinary Slack message that tags `@Claude`. For a marketing team, the channel might be an intake channel where other teams post requests, a campaign channel during a launch, or the channel where lead numbers get discussed. Claude posts its progress in the thread of your message, and the result lands in that same thread. What comes back depends on the prompt: an answer with the doc it came from, a channel recap, a send-ready draft, a list of CRM records, or a scheduled digest.